**Claude Sonnet 5.5 cache read pricing, before and after**

Claude Sonnet 5.5 prompt cache reads, the tokens read back from the prompt cache, changed price on October 7, 2026:

| | Before | After |
|---|---|---|
| USD per million tokens | $0.20 | $0.10 |
| Multiple of base input price | 0.1x | 0.05x |

Cache writes and every other price were left unchanged. The price of a cache read differs by model, so these numbers describe Claude Sonnet 5.5 and should not be applied to other Claude models.